**Why do some plugin options show in `/config` and others don't?**

*My plugin has three `userConfig` options. I see one in `/config`, and a teammate sees none. What gives?*

Claude Code adds a row to the `/config` panel for each `userConfig` option of each enabled plugin, with two exclusions. Options marked `sensitive` are left out, and so are `multiple` lists, the string options that hold an array. If your two missing options are of those kinds, that accounts for your view.

For your teammate, check two things. The rows require Claude Code v2.1.269 or later, so an older version won't display them. The plugin also has to be enabled, since only enabled plugins contribute rows.